Food-truck owners want weekly leads on street fairs and markets. Today an intern copies event links into a spreadsheet that the agent reads, and the developer would like the agent to search and open pages itself.

A research agent in Claude Managed Agents (beta) gets web access through the `agent_toolset_20260401` tool. Its `configs` list takes one entry per tool, and the two needed are `web_fetch` and `web_search`. The toolset's `default_config` can set `{"permission_policy": {"type": "auto"}}`. In the Python SDK, this argument goes to `client.beta.agents.create`:

```python
tools=[{
    "type": "agent_toolset_20260401",
    "default_config": {"permission_policy": {"type": "auto"}},
    "configs": [
        {"name": "web_fetch", "enabled": True},
        {"name": "web_search", "enabled": True},
    ],
}]
```

If the agent's roster includes `{"type": "self"}`, the copies it spawns share these tools, so each can research a different town. A separately created worker agent uses its own `tools` and needs its own entries.